Reading memories, deleting memories, redacting memory versions and deleting the whole store all remain possible once an agent memory store has been archived. What stops working is attaching the store to new sessions, creating or updating its memories, and updating the store. There is no way to reverse the archiving. These rules are documented with the `archived_at` attribute of the `anthropic_beta_memory_store` data source in the Anthropic Terraform provider.